**Monitoring `spawn-runner` saturation on a Claude Code self-hosted runner**

*Question:* Is there a metric that tells me when the orchestrator for our self-hosted runners has no free `spawn-runner` capacity left?

*Answer:* There is, starting with Claude Code 2.1.348. The December 15, 2026 release added orchestrator metrics for the self-hosted runner that cover two things. First, they show when every `spawn-runner` hook slot is busy, which is the saturation signal you're asking about. Second, they show failures that could not be reported to Anthropic. Both additions arrived in the same version, so make sure your self-hosted runner setup is on 2.1.348 or later before you look for them.